Anthropic's Compliance API has two scopes of coverage, depending on the endpoint called. The Activity Feed surfaces administrative and resource events across the entire organization. The content endpoints are narrower and serve Claude Enterprise data only. That group consists of the endpoints for chats, files, projects, project attachments, local session transcripts (sessions on users' machines) and remote session transcripts (sessions in the cloud).